**Q: Ballpark, what does one `/code-review ultra` run cost?**

Typically $5 to $25 per review once any free runs are used up. Where a review lands in that range depends on the size of the change being reviewed. You don't have to guess in advance: when you run `/code-review ultra` in Claude Code, the launch dialog shows an estimate, and the typical cost matches it. The command starts ultrareview, a multi-agent code review that runs in a cloud sandbox. Pro, Max, and Ultra accounts get 3 one-time free runs before charges begin, while Team and Enterprise plans have none. Because ultrareview is a research preview, these prices may change.